Last week the team behind a ski-resort snow-report writer chose a new service account to run its OAuth app. An old cron job still signs in with the previous one, and each morning its calls come back as 403 `user_profile_not_billable`.

The writer uses linked billing in Claude Platform OAuth (beta) to charge resorts for Claude API usage. Such a request has to authenticate in one of two ways: as the app's operator service account, or with a customer's access token. A service account that operates no OAuth app is refused, and a replaced operator with no other app falls in that group. An API key that isn't bound to a service account is refused the same way.

The repair is in the cron job: give it the current operator service account's credential or the resort's access token. Asking resorts to link again changes nothing.